`retrieve_metadata` is one of five Files API methods available on `client.files()` in the Anthropic Rust SDK, and it is the one for reading a file's metadata. Alongside it, `list` lists files and `delete` removes one. The other two move file contents: `upload` sends a file up, and `download` fetches a file that Claude created. No beta header is required for the Files API in Rust.